An administrator of Claude for Government with a question about credits, usage, members, or settings, or one who wanted a support case drafted, gained a way to get that from Claude inside the Admin Console. The feature shipped in release 2026.12.07.1 under the name **Ask Claude**.